At a ski resort, one developer supports every department. In a single week she is asked to repair a broken lift-pass checkout, find patterns in rental sales, draft the morning trail report, interpret webcam stills of the slopes, and build an assistant that calls the booking system. She wants one model that is both capable and quick enough for all of it.

Claude Sonnet 5.6 (model ID `claude-sonnet-5-6` on the Claude API) matches this list. Anthropic positions it as "the best combination of speed and intelligence," built for coding, agent, and enterprise workloads that are well scoped. Each request lines up with one of its typical uses: the checkout is a bug fix, the sales question is data analysis, the report is content creation, the webcam stills call for visual understanding, and the booking assistant combines targeted code generation with agentic tool use.